If only flagged items get rechecked, an issue the first agent never flagged stays hidden. Claude Managed Agents (beta) dynamic workflow runs can address this through the system prompt, in wording fitted to the domain:

```text
In a run, use one agent per report. Have a second agent review every report, flagged or not. Redo whatever fails review, then review it again.
```

Reading in parallel and merging results makes a run fast and broad, and reviewing all items improves its quality. This second look suits audits, reviews, research and requests that stress accuracy or completeness.